Sonnet 4-series pricing covers Claude Sonnet 4.6, Claude Sonnet 4.5 and Claude Sonnet 4 with one set of USD rates per million tokens: $3 for base input, $3.75 for 5-minute prompt cache writes, $6 for 1-hour prompt cache writes, $0.30 for cache hits and refreshes (reads of a cached prefix), and $15 for output. Two of the three models are retired. Claude Sonnet 4.5 is retired except on Amazon Bedrock (bedrock-runtime), and Claude Sonnet 4 is retired except on Claude Models on Google Cloud (Google managed).